*We want our documentation bot on Claude Managed Agents (beta) to fetch pages from our docs site only, and never to search the web. Some sessions run on our own machines. Do I need a different setup for each environment type?*

One mechanism serves both types, because the controls sit in the agent toolset. Set `enabled: false` on `web_search` to switch it off. For `web_fetch`, put your docs domain in `allowed_domains`; its counterpart, `blocked_domains`, names domains to exclude. These restrictions are set per tool, so the two tools can have different rules.

The toolset route matters most for your self-hosted sessions. A self-hosted environment places no limit of its own on `web_search` or `web_fetch`, since `networking` settings do not apply to it.